**Theme Examples: marketplace listing details**

Theme Examples, the example plugin of animated chat backdrops for the Claude desktop app, is listed in the Claude marketplace under the category Claude settings. Its developer tier is Verified, the tier for plugins from developers whose identity Anthropic has verified. Under "What's included", the listing shows one item, `register.tsx`, which is labeled as a hook.